Helping a user understand something is the reason Claude builds visuals inside a conversation. When a topic is easier to grasp as a picture of its parts or its numbers, the fitting output is a diagram, chart, or interactive visual, which Claude can construct on web and desktop as a beta feature. The user can then interact with the result and ask follow-up questions about it.